**`computer_20251124` and `localhost:8080`: two 400 errors on Claude Opus 5.6**

`computer_20251124` is a computer use tool that Claude Opus 5.5 accepts on Amazon Bedrock and Claude Opus 5.6 refuses with a 400 error. Its replacement is the `computer_toolset_20260801` toolset, and the agent loop needs updating along with it. `localhost:8080` illustrates a second rejection: the MCP connector on Claude Opus 5.6 returns 400 for some server names that Claude Opus 5.5 allows, here because of the colon. Renaming the server resolves it.